**I have a certificate ID for Anthropic's Tunnels API. I assume that's all I need in the URL to look that certificate up?**

Not quite: the path takes the tunnel's ID too. Get Tunnel Certificate retrieves a single certificate with a GET request whose path nests the certificate under its tunnel:

```
GET /v1/tunnels/{tunnel_id}/certificates/{certificate_id}
anthropic-beta: mcp-tunnels-2026-06-22
```

Both `{tunnel_id}` and `{certificate_id}` have to be filled in. The second line above is the beta header that the Tunnels API requires. The API is in research preview, so this endpoint, like the rest of it, may change without a deprecation period.